**Say Claude sends click, type, screenshot in one response and the click fails. Should I go ahead and try the other two, just in case they work?**

Stop at the click. A multi-action response from the `computer_toolset_20260801` toolset is called a batch action, and its blocks must be executed one at a time, in the order they appear in `content`, halting as soon as one fails.

The reason is dependency between steps. A later action usually assumes the earlier ones worked: `type` sends its text to whatever the click before it focused, so without a successful click the text may not reach the intended field. Halting applies to execution only. You still owe the Claude API a `tool_result` for each `tool_use` block, including the ones you skipped.